Someone maintaining a swimming pool's lane-booking site has a CSV of last month's reservations on disk and wants an agent to look for the busiest hours. The sticking point is how to send the file from PHP.

For a Claude Managed Agents session, the upload is made on `$client->files`, even though sessions themselves are created under `$client->beta`. The `file` argument takes an `Anthropic\Core\FileParam`. Its `fromResource` method wraps an open PHP file handle, such as the one `fopen` returns, along with a `contentType`, here `text/csv`.

```php
use Anthropic\Core\FileParam;

$csvPath = 'data.csv';
$file = $client->files->upload(
    file: FileParam::fromResource(fopen($csvPath, 'r'), contentType: 'text/csv'),
);
echo "File ID: {$file->id}\n";
```

The returned `$file->id` is what the site later lists in a session's `resources` to mount the file. This code is written for PHP SDK 1.0.0 or later.